**Q: Can I temporarily stop screen sharing in a Zoom cobrowse session and pick it up again afterward? What calls do that?**

The Zoom Cobrowse SDK has a pair of methods for this. `pause()` pauses screen sharing and `resume()` resumes it. Both are called on the `cobrowse` instance created by `new ZoomCobrowse(config)`:

```javascript
cobrowse.pause();
```

```javascript
cobrowse.resume();
```

The Cobrowse SDK API reference in the partner-built Zoom plugin (Anthropic's knowledge-work-plugins repository) shows these two calls without `await` and without arguments. That differs from its examples for `startSession()` and `endSession()`, where each call is awaited.